**Where Claude Code's OAuth and API Console URLs moved**

OAuth URLs and API Console URLs in Claude Code once pointed to console.anthropic.com. Version 2.1.7 of the tool changed that, and the Claude Code changelog records the switch among that release's changes. The domain that replaced console.anthropic.com for both sets of URLs was platform.claude.com.